The jurisdiction note in the memo produced by the `/oss-review` skill, part of Anthropic's claude-for-legal ip-legal plugin, says open source license enforceability varies. It gives three examples: AGPL's network trigger has not been broadly tested in court, GPL-3.0's patent clause reads differently under US versus EU patent law, and dedications to the public domain are not universally recognized. The memo should state the governing-law choice for any downstream distribution, such as vendor agreements incorporating the code, and flag jurisdictions the practice profile marks as escalate.